After a week of prototyping a podcast-transcript editor, a developer has a dozen throwaway container setups cluttering her account. She writes a cleanup script, but it reports every removal as a failure because it treats only status 200 as success.

In Claude Managed Agents (beta), those setups are environments, the reusable templates used to spin up session containers. One is removed with the `DELETE` method on its path:

```
DELETE /v1/environments/{id}
```

This call returns 204, so the script should accept 204 as the expected result of deleting an environment. To find the candidates, it can first call `GET /v1/environments`, which is paginated with `limit` and `page`, and then send one `DELETE` for each prototype's ID. Deleting is a separate operation from archiving, which makes an environment read-only.